**Briefing: Claude Design became part of Claude on December 14, 2026**

Anthropic published an entry in the Claude changelog on December 14, 2026, titled "Claude Design is now built into Claude." Claude Design is the product for creating designs with Claude, and it previously had its own site at claude.ai/design. The announcement described the result of the change this way: "You can now go from an idea to a design in the same Claude conversation."

**Where a design starts.** Claude Design now works inside Claude, and there are three places to begin:

- any chat
- Claude Code
- the Artifacts page

New designs open on a full canvas.

**Who has it.** Six plans include Claude Design: Free, Pro, Max, Ultra, Team, and Enterprise. The list covers the Free plan, so access is not limited to the other five.

**What happened to the old site.** Anthropic closed claude.ai/design on December 14, 2026, the same date as the changelog entry. Its stated reason was that designing no longer needs a separate site. The address still leads somewhere: a person who goes to claude.ai/design now finds that Claude opens in place of the former site.

The two parts of the announcement are linked. Because a conversation in Claude can now carry an idea through to a design, Anthropic retired the standalone site that had been used for that work.